**The MDM templates for Claude Code are in Anthropic's own repo, so I assume they're officially supported and I can ship them as they are. Right?**

No. The README for `examples/mdm` in the anthropics/claude-code repository carries this warning about its device management templates: "These examples are community-maintained templates which may be unsupported or incorrect. You are responsible for the correctness of your own deployment configuration." The warning covers the whole set of templates for Jamf, Iru (Kandji), Intune and Group Policy. Review each file, adjust it to your needs, and follow the README's advice to test on a single machine before deploying to your fleet.